The sprint-planning skill in Anthropic's product-management plugin (GitHub repository anthropics/knowledge-work-plugins) has a description that names four occasions for using it. These are kicking off a new sprint, sizing a backlog against team availability while accounting for PTO (paid time off) and meetings, deciding what is P0 versus stretch, and handling carryover from the last sprint. In the skill's terms, P0 work must ship, and carryover is anything left unfinished from the previous sprint.